A language-tutoring app returns the model's complete earlier replies, reasoning included, on each new turn. It also tidies old messages and rewrites its standing instructions as a lesson goes on. After a trial move from Claude Sonnet 5.5 to Claude Sonnet 5.6, those requests start failing.

Edits to earlier turns return errors by default on Claude Sonnet 5.6. The rule for any starting model is that if you send thinking blocks back through the Messages API, you keep three things unchanged: earlier turns, the system prompt, and tools. The app should stop tidying old messages and leave its instructions fixed within a lesson.

The migration itself may call for a revised system prompt or tool list. When coming from Claude Sonnet 5.5 or Claude Haiku 5.5, apply any such step in new conversations. Here, the revised prompt goes out with lessons that start after the change.